A numbered history of instructions now exists for every agent in Shahboz Ibragimov's fleet, because any change to those instructions is stored as a new version. The system prompts began as skills in his Claude prototype, the deployment schedules began as scheduled tasks, and the memory store replaced a shared folder on his laptop. Ibragimov, an Anthropic business development representative in Japan, reported these conversions in October 2026 as the result of moving the prototype to Claude Managed Agents.